**If we go direct to the database, will a rollback put us back behind the pooler?**

*Before upgrading self-hosted Claude Managed Agents to 0.20.0 we want to skip PgBouncer (transaction mode today) and connect straight to the database. My plan was to edit only the new release's config, like most upgrade settings.*

This case is an exception to that habit. Point your servers' connection string (`database.url` on Kubernetes) at the database itself in the files of both releases, old and new. With both changed, a rollback connects directly too. Then apply the change only to the release that's running now, because transaction mode has to end before the upgrade.

Beforehand, allow 29 connections per server on Docker Compose or 58 on Kubernetes in the database and any pool. Requests can fail while you switch.